About one month, rather than six, was the time it took to get an AI agent running in production inside a customer's environment. The company behind that figure is Tribe AI, an Anthropic partner and Claude customer whose clients are large companies in regulated industries. Anthropic reported the number as one of the headline results in its Tribe AI customer case study.